# How to turn a Claude-built study app into a course-specific study kit

These steps assume that Claude has built you an interactive learning tool, such as an anatomy explorer using illustrations from the `@ebi-gene-expression-group/anatomogram` npm package.

1. **Paste your course material in full.** Give Claude the entire textbook chapter, lecture notes or syllabus that the app should cover. Claude's context window handles substantial material, and Claude extracts structure and prioritizes content more effectively from a complete text than from your condensed version.

2. **Check the panels before you study from them.** The anatomogram package provides the accurate illustrations, but the words in the information panels (each structure's function, clinical relevance and quick facts) are written by Claude. Click through a few structures, compare the text with your textbook or notes, and ask Claude to correct any mismatch.

3. **Add self-testing.**

   ```text
   Add a quiz mode where I'm shown a description or function and have to
   identify the correct structure. Track my accuracy and show which
   systems I struggle with.
   ```

4. **Ask for more detail where you want it.** You might request additional body systems or a more detailed brain view.

5. **Generate companion materials from the same data.** Request a printable PDF study guide organized by system and a set of Anki-compatible flashcards to import, with terminology and clinical correlations kept consistent with the app.

Send these requests in the conversation where the app was built. Across an extended conversation, Claude maintains your design decisions and technical context, so a tenth iteration still reflects the original aesthetic requirements, the technical constraints and every refinement in between.